**Defense Access: Multi-Factor Authentication**

Defense Access, an access level of Anthropic's Cyber Verification Program (CVP), phases in its multi-factor authentication (MFA) rule in two steps. From the time of access, MFA must be enabled on all accounts that can sign in to the Granted Workspace (the workspace with the grant) or hold credentials for it. By December 15, 2026, the "Cutoff Date", those accounts must use phishing-resistant MFA, meaning a FIDO2/WebAuthn security key, a passkey, or a smartcard/PIV, and email magic-link sign-in must be disabled.